A build engineer maintains a Claude Code self-hosted runner. Her team has a repository with the same owner and name reachable under two different host names, and she needs to know where each copy lands on disk.

Claude Code 2.1.329 changed the runner so that a second host name's clone of the same owner/name goes under this path in the base folder:

```
_repos/clones/<host>/
```

No existing clone moves because of this change.

A related change in 2.1.329 needs more attention. Repositories with unusual characters in their address path now clone anew in a new folder. The old clone stays put, but rules and volumes that name the old folder stop applying. If she has such a repository, anything that names its old folder no longer takes effect.